**Q: With shopping and travel apps now inside Claude, my understanding is that Anthropic still said there would be no ads or sponsored picks. Correct?**

Correct. In the April 23, 2026 announcement that added everyday-life connectors, meaning outside apps such as Instacart and Tripadvisor that users link to Claude, Anthropic wrote: "Claude is ad-free and will stay that way." It also stated that there are no paid placements or sponsored answers in conversations with Claude. The statement covered the situation on that date and included Anthropic's commitment to keep Claude ad-free in the future.